You notice that a service credential ended up baked into a sandbox image and may have been exposed. For a self-hosted Claude Managed Agents (beta) environment, act at once: revoke the credential, then generate a new one. The revocation applies from the next call the worker makes, because the check happens with each request. The credential in question is the environment service key, `ANTHROPIC_ENVIRONMENT_KEY`, which belongs in a secrets manager and should stay out of environment files and sandbox images.